For a crossword-clue generator on Claude Opus 5.6, a developer wants declined requests tried first on `claude-opus-5` and then on `claude-opus-5-5`. She hesitates because Claude Opus 5 itself permits only `claude-opus-4-8` as a backup.

Her order passes the check. Claude Platform compares every entry of a `fallbacks` list with the permitted fallback models of the model that was requested, never with those of the entry before it. Claude Opus 5.6 permits both of her choices. She does need access to each one, since a model that she can't access counts as not permitted.

The same rule governs a retry that redeems fallback credit with a credit token: it must target a permitted fallback model of the requested model. Only a retry sent without a token is free of the rule and can go to any model.